To pinpoint bottlenecks and autonomously iterate on performance, Claude can be given granular profiling context, and one Claude marketplace listing says that its plugin supplies it. The route named for this is the CodSpeed MCP server. The plugin that relies on that server is CodSpeed, a performance testing toolkit whose listing at claude.com/marketplace/plugins/codspeed makes these claims.